The `supplier-quote-request` skill in Claude for Manufacturing has a label for each mismatch between ERP vendor records and the plant's approved-suppliers table. A vendor present in the ERP but absent from the table is listed as "not confirmed approved", since the ERP holds vendors, not which are approved for what. An approved ID with no matching vendor record is listed as "approved in Plant context, not found in vendor records". In that second case a name or contact may be missing, which the buyer needs to know before drafting to that supplier.